Restarting the Linear bridge for Claude Managed Agents (anthropics/claude-quickstarts, `managed-agents/linear`) leaves replies intact but weakens Stop. Replies are routed from the session's `metadata`, which survives. Stop relies on knowing which Claude session serves which Linear session, and that knowledge is held only in process memory, so for an older run the bridge reports that it has no record and makes no false claim of having stopped it. The quickstart's production advice is to persist the `linear_session_id → session.id` mapping in Redis or a DB.